**What a plugin runs locally during a session**

During a session in Claude Desktop for Claude for Government, one part of a plugin can execute on the user's computer when the session reaches certain defined points. A plugin is a package that adds capabilities to Claude in a single step, and it may also contain skills, slash commands, or sub-agents. The component that runs on the local machine at those set moments is the plugin's hooks.